In a Perforce workspace, synced files have their owner-write permission bit cleared until `p4 edit` opens them. Claude Code can respect this so that its edits don't slip past Perforce change tracking: Edit, Write and NotebookEdit refuse a file missing the owner-write bit and return a `p4 edit <file>` hint. The environment variable that switches on this protection is `CLAUDE_CODE_PERFORCE_MODE`, given the value `1`.

```json
{
  "env": {
    "CLAUDE_CODE_PERFORCE_MODE": "1"
  }
}
```